**Runbook: replacing an agent that has no IAM role on Claude Platform on AWS**

Use this runbook when an existing Claude Managed Agents agent must run as a scheduled deployment (beta) on Claude Platform on AWS and was created without `execution_identity`. On that platform, every scheduled run opens its session as an IAM role in your AWS account. A request to create a deployment for an agent that lacks the field fails with a 400 error.

1. **Plan for a new agent.** The role can be supplied only at agent creation, so the existing agent cannot be given one. The Claude Console cannot set it either.

2. **Check the caller.** The IAM principal that sets the role needs `iam:PassRole` on it. None of the managed policies includes that permission. The role has to be in the same AWS account.

3. **Confirm the model.** Scheduled deployments support claude-fable-5-2, claude-fable-5-1, claude-fable-5, claude-mythos-5-2, claude-mythos-5-1, claude-mythos-5, claude-mythos-preview, claude-opus-5-6, claude-opus-5-5, claude-opus-5, claude-opus-4-8, claude-opus-4-7, claude-opus-4-6, claude-opus-4-5-20251101, claude-sonnet-5-6, claude-sonnet-5-5, claude-sonnet-5, claude-sonnet-4-6, claude-haiku-5-5, and claude-haiku-4-5-20251001.

4. **Create the replacement agent** with `execution_identity` set to a value of this shape, using your own role's ARN:

```json
{"type": "aws_role", "role_arn": "arn:aws:iam::123456789012:role/example-role"}
```

5. **Create the deployment** against the new agent's ID rather than the old one.